A customer-service trainer is judging a demo shopping assistant and needs a yardstick for its replies. The retail README in Anthropic's anthropics/commerce-agents repository supplies one: single test prompts, each run in a fresh session, paired with a description of a good answer.

Three storefront cases cover everyday service. Asked to reorder a resistance band set, a good answer finds it in order history, adds one to the cart and says today's price differs from the price paid then. Asked about returning an unused yoga mat, it reads the order and the sample returns policy, counts 30 days from the delivery date, says the window has closed and does not open a return. Asked for a universal travel adapter that can charge a laptop, it runs one search and shows one card, the 65 W adapter, with no clarifying question.